**When `claude --worktree` exits with an error in an untrusted directory**

An interactive Claude Code launch with `--worktree` stops with an error if the directory hasn't been trusted yet. The fix is a single plain run of `claude` in that directory, during which you accept the trust dialog. After that, the worktree session can start. Non-interactive runs are treated differently: `claude -p --worktree` doesn't need prior trust. Adding `--restricted` to that command removes the exception, so the trust dialog has to be accepted first.